The model `claude-sonnet-5-6`, or Claude Sonnet 5.6, offers the best combination of speed and intelligence for well-scoped workloads in coding, agents, and enterprise applications. One default differs from the previous version. Claude Sonnet 5.5 runs at `high` effort unless told otherwise, while Claude Sonnet 5.6 starts at `medium`. An application on Claude Platform that wants to stay at `high` after upgrading has to set that level explicitly.